`stop_details` (`stopDetails` in Java and PHP, `StopDetails` in C# and Go) reports the policy category, when one exists, after safeguards block a compaction summary. The situation arises in the Claude Messages API under threshold compaction, the beta `compact_20260112` edit that summarizes older context, with `pause_after_compaction` on. The pause still happens and the stop reason reads `refusal`. Because the `compaction` block holds no summary, the client continues from its original messages.